Whether the last similar job made money shows up in its actual cost, not its standard cost. For that reason a bid/no-bid recommendation rests on actual cost from comparable closed work orders, alongside capability and the constraint check. An estimator weighing an old comparable also needs to know, without going to look, that it was priced in another material market, so every comparable is dated to its work order's close and its age is stated. Step 6 of customer-inquiry-intake, a Claude for Manufacturing plugin skill, works this way.